**Questions and answers about Exporter.dev in the Claude marketplace**

*Who makes Exporter.dev?*

The Claude marketplace credits the Exporter.dev plugin to system operator. The credit on the plugin's page reads "Made by system operator".

*Is Anthropic the maker of the plugin?*

Anthropic is not the credited maker. Its name appears on the Exporter.dev page in the mark "Anthropic verified", while the maker is given as system operator.

*Which services does Exporter.dev work with?*

The plugin's description names two of them, Linear and Notion. Both are covered by this one plugin.

*What can a user do with it?*

According to its marketplace description, Exporter.dev lets users search their Linear and Notion, read them, and see what changed. The exact wording is "Search and read your Linear and Notion, and see what changed."

*What kind of item is Exporter.dev, and where is it listed?*

It is a plugin, and it appears among the plugins of the Claude marketplace on claude.com. The address of its page is https://claude.com/marketplace/plugins/exporter-dev, where the plugin's name is written as exporter-dev.